Approval of server-managed settings is stored, along with the approved settings, in Claude Code's configuration directory. That matters when a command ran under a different user account or with `CLAUDE_CONFIG_DIR` set: the `claude` session used for approving has to be launched likewise, so the two share one directory. Launch it in a terminal, approve if the dialog shows, then repeat the halted command. This clears the "managed settings need your approval" message.